Valuation & Estimates occupies pages 8-10 of the earnings update report defined by the earnings-analysis skill in the earnings-reviewer agent plugin (Anthropic's financial-services repository). It opens with a 1-2 page Updated Valuation. The discounted cash flow (DCF) update there shows old and new inputs, marks terminal growth and WACC (weighted average cost of capital) as unchanged in the template, and gives the new fair value beside the prior one.

```
Updated DCF inputs based on Q[X] results:
- Revenue growth FY24E: X.X% → X.X% (raised/lowered)
- EBIT margin FY24E: XX.X% → XX.X%
- Terminal growth: X.X% (unchanged)
- WACC: X.X% (unchanged)

Updated DCF fair value: $XXX (prior: $XXX)
```